**`workspace.external_key_id` in the attach response**

`workspace.external_key_id` shows which customer-managed encryption key (CMEK) is attached to a Claude Platform workspace. It comes back from `client.organization.workspaces.update()`, the Python SDK call to the Admin API that performs the attachment. The first argument is the workspace ID, which begins with `wrkspc_`. The request can be refused, and an attachment that goes through is irreversible.

```python
workspace = client.organization.workspaces.update(
    "<workspace-id>", external_key_id="ekey_<id>"
)

print(f"id: {workspace.id}")
print(f"external_key_id: {workspace.external_key_id}")
```